**Q: I run Claude Code in `bypassPermissions` mode inside a container, and `rm -rf "$DIR"/*` still gets stopped. How should it be written?**

Claude Code flags a glob or trailing slash directly under a shell variable because the command becomes a removal from the filesystem root when the variable is empty. Either use a literal path, or guard each expansion so the shell stops with an error when the variable is unset or empty:

```bash
rm -rf "${DIR:?}"/*
```

A removal whose expansions are all guarded this way passes that check. In `bypassPermissions` mode it then runs without a prompt, unless another critical-path check (the protection for directories such as the root, home, and working directory) flags it. The prompt itself names the flagged `rm` and says how to rewrite it.